`memory` and `chain_of_thought` are the two lists kept by the `loop` function in the Python evaluator-optimizer recipe of the Claude Cookbook (December 2024). `memory` stores each generated result so that earlier attempts can be fed back to the generator. `chain_of_thought` stores one dict per attempt, holding the generator's thoughts and its result, and is returned alongside the final result. Both lists are appended to after every generation.

```python
memory = []
chain_of_thought = []

thoughts, result = generate(generator_prompt, task)
memory.append(result)
chain_of_thought.append({"thoughts": thoughts, "result": result})
```